Two internal tools at a ski resort read the same lift-announcement plugin and print the same error with different spellings. One shows `scan_unavailable` and the other shows `scan-unavailable`, and the lookup table they share matches only the first.

The difference lies in what each request sends. In Claude Platform's Plugins API, a request that sends the `ce-plugins-2026-09-01` beta receives the `reason` values of an `errored` content scan with hyphens in place of underscores:

| Underscore form | With `ce-plugins-2026-09-01` |
| --- | --- |
| `scan_invalid_archive` | `scan-invalid-archive` |
| `scan_did_not_finish` | `scan-did-not-finish` |
| `scan_unavailable` | `scan-unavailable` |

Each row is one reason in two spellings, with one remedy. The developer checks which tool sends that beta, then makes the lookup table match the hyphenated forms for that tool's responses.